**Getting a full list out of your old assistant**

Daniel, a backend developer moving to Claude, asked his old AI service what it knew about him and got a vague three-line summary. For a memory import into Claude, Anthropic recommends a prompt written to collect all your context in one chat. It opens:

```
I'm moving to another service and need to export my data. List every memory you have stored about me, as well as any context you've learned about me from past conversations. Output everything in a single code block so I can easily copy it. Format each entry as: [date saved, if available] - memory content.
```

The prompt also asks the service to preserve his words verbatim where possible, not to summarize, group or omit entries, and to confirm afterward whether the set is complete. Claude's import flow, which is experimental, displays the full prompt.